**Choosing a Linux toolkit for a Zoom app by appearance and build tool**

A developer who wants a Zoom SDK desktop app on Linux to have a platform-native look and feel gets that from Qt, whereas a GTK app takes its appearance from the GTK theme. CMake works for building either one, and Qt also allows qmake. Difficulty does not separate them, since both learning curves are rated moderate. These ratings are those of "SDK Wrappers and GUI Integration", the guide in the partner-built Zoom plugin in Anthropic's knowledge-work-plugins repository.